# Side-by-Side Costing: One Cache-Heavy Workload on Four Claude Models

Suppose a coding assistant consumes, in a month, 100 million tokens read from the prompt cache, 5 million uncached input tokens and 2 million output tokens. A cache read is priced as a share of the model's base input price, and the share differs by model. It is 10% in general, 5% on Claude Opus 5.6, Opus 5.5, Sonnet 5.6 and Sonnet 5.5, and 2.5% on Claude Fable 5.2, Mythos 5.2, Fable 5.1 and Mythos 5.1.

| Model | Base input / output per MTok | Cache read per MTok | Reads + input + output | Total |
| :-- | :-- | :-- | :-- | :-- |
| Claude Fable 5.1 | $10 / $50 | $0.25 | $25 + $50 + $100 | $175 |
| Claude Fable 5.2 | $8 / $40 | $0.20 | $20 + $40 + $80 | $140 |
| Claude Opus 5.6 | $4 / $20 | $0.20 | $20 + $20 + $40 | $80 |
| Claude Sonnet 5.6 | $2 / $10 | $0.10 | $10 + $10 + $20 | $40 |

MTok means one million tokens. Claude Opus 5.6 has half the base input price of Claude Fable 5.2, yet their cache reads cost the same, because 5% of $4 equals 2.5% of $8.

The totals leave out cache writes. On Claude Fable 5.1 a 5-minute cache write costs $12.50 per MTok and a 1-hour write costs $20. They also assume no batching, and the Batch API would halve the input and output prices.

Claude Haiku 5.5 is priced from $0.10 / $0.50, a starting figure, so it has no row here. All five models offer a 1M context window and 128K max output. The first two rows compare a legacy model with its successor: Claude Fable 5.1 is still available, but Anthropic recommends considering Claude Fable 5.2, the current Fable model.